A car-wash chain emails weekly reports and wants to embed the traffic graph that a remote tool draws. Its developer scans the top level of Claude's response for a picture and finds none.

With the MCP connector (beta) and the `mcp-client-2026-11-21` header, images from a Model Context Protocol (MCP) tool sit one level down, in the `content` array of the `mcp_tool_result` block. Each is a base64 `image` block:

```json
{
  "type": "mcp_tool_result",
  "tool_use_id": "mcptoolu_014Q35RayjACSWkSj4X2yov1",
  "is_error": false,
  "content": [
    { "type": "text", "text": "Cars per day" },
    {
      "type": "image",
      "source": {
        "type": "base64",
        "media_type": "image/png",
        "data": "iVBORw0KGgoAAAANSUhEUgAA..."
      }
    }
  ]
}
```

Locate the result by its `type`, not by position: a Messages API response can open with `mcp_tool_listing` blocks, which record a server's tools. `media_type` gives the format and `data` holds the encoded picture. Check the inner `type` too, since a `text` block replaces any omitted image.